Screenshots and timestamps are all that a ferry operator's timetable bot keeps when a Claude call misbehaves. Its developer invented a local trace number too, but nobody outside the company can look that up.

Claude in Microsoft Foundry already supplies identifiers for debugging and tracing. They arrive in the HTTP response headers: `request-id` and `apim-request-id`, where APIM stands for Azure API Management. The bot should read both headers from each response and store them beside its own trace number.

When contacting support, include the pair rather than just one of them. Together the two values help teams quickly locate and investigate the request across both Anthropic and Azure systems.